**Indirect prompt injection is not limited to async tools**

Indirect prompt injection means that an attacker embeds instructions in text that reaches Claude through tool output, hoping to redirect it. Tickets, emails, build logs and fetched pages are typical carriers, since each can hold text from outside your control. On Claude Platform the attack is possible with any tool. Async tools, whose results can come long after their calls, raise the chance of faked results but are not required for injection.